A public library's search agent asks Claude to check 24 branches for a book at once. Worried that two dozen calls and two dozen results will put earlier saved text out of reach, the developer has begun splitting the lookups into small batches.

On the Claude API, prompt caching makes that workaround unnecessary. Each breakpoint, a block marked with `cache_control`, looks back at most 20 positions for an entry that a prior request wrote. A run of consecutive `tool_use` blocks counts as one position, and a run of consecutive `tool_result` blocks counts as one position too. The 24 calls and 24 results thus occupy two positions, so a turn with many parallel tool calls does not by itself push the previous request's entry out of the window.

Other blocks added in the same turn still count, and this grouping is stated for the Claude API specifically.